**Q: So the output of claude-for-legal's `oss-review` is only a starting point, and a lawyer still makes the call?**

That's right. The `oss-review` skill in Anthropic's `ip-legal` plugin calls its output "a first-pass classification." It explains that copyleft analysis depends on the deployment model, the degree of linking and the jurisdiction, and sometimes on legal questions that have not been tested in court. The two it singles out are AGPL's "interacts over a network" and GPL-3.0's patent clause. For any package classified as strong copyleft or license-unknown, an attorney evaluates it before the dependency ships or the code is released. In the skill's words, "The skill reports what it found; the lawyer decides what to do."